One monorepo at Ingrid's robotics company gets far more pull requests than everything else, and she fears it will consume the review budget that smaller teams also rely on. She has been tracking it in a spreadsheet.

A repository-level monthly spend limit replaces the spreadsheet. An Owner can set one for a single repository, with separate limits for Claude Code Review and for PR Steward, and may set either or both. The organization's other limits still apply, so a repository under its own limit can still have reviews skipped if, for example, usage credits run out. Amounts are in US dollars at list price, before discounts, and spend resets on the first of each month (UTC). Ingrid sets the limit in the repository's **Edit** dialog under **Organization settings > Claude Ship**.